**Writing a preflight check for `group_by` in Python**

A client can catch several `400` errors before it calls the usage or cost endpoint of Claude's usage and cost analytics API (project and tag reports are in beta, header value `analytics-usage-cost-2026-08-24`). This Python function covers tag counts, chat and session tag groupings, and parent organization keys. It isn't a complete check of every grouping limit.

```python
def preflight(group_by, time_bucket_width, days, parent_key):
    tags = [g for g in group_by if g.startswith("tags.")]
    apps = [g for g in tags if g.startswith("tags.claude_apps[")]
    dims = [g for g in group_by if g not in tags]
    other = set(dims) - {"claude_project_id", "cost_type", "token_type"}
    daily = time_bucket_width in (None, "1d")
    by_project = "claude_project_id" in dims

    problems = []
    if len(tags) > 5 or len(dims) > 5:
        problems.append("too many tags or dimensions")
    if apps and by_project and not daily:
        problems.append("claude_apps with claude_project_id needs 1d or unset")
    if apps and len(tags) > 1 and (days > 3 or not daily):
        problems.append("claude_apps with another tag: 3 days, 1d or unset")
    if parent_key and by_project and (other or not daily or days > 31):
        problems.append("parent key: first row of limits only")
    return problems
```

The first test keeps two separate counts. Project tags and chat and session tags add up toward the limit of five tags, and neither kind counts toward the five dimensions.

The next two tests encode how `tags.claude_apps[<key>]` departs from the project tag limits. Alongside `claude_project_id`, the bucket width has to be `1d` or unset. Alongside any other tag, project tags included, the request is treated as grouping with another dimension, which caps the range at 3 days and doesn't support `1h` or `1m`.

The last test applies to a parent organization's key, which reports across child organizations. Its grouping by `claude_project_id` allows up to 31 days, daily or unset buckets, and no other dimension such as `model`. `cost_type` and `token_type` aren't counted as other dimensions, so the function subtracts them.